An organization's business associate agreement (BAA), its encryption keys, and its retention settings such as zero data retention don't reach requests that a third-party app runs in the app's own organization. That is where requests run when a Claude Console organization connects an app through linked billing. For this reason, an organization that has HIPAA, FERPA, or CMEK requirements can't link an app while linked billing remains in beta.